**Planning a roster of specialists**

Twenty-five different specialist agents won't fit in one lead agent's delegation list in Claude Managed Agents (beta), because that list stops at 20 unique agents. A single file-analysis agent called many times over is a different matter: it occupies one entry, and the lead can run multiple copies of it up to the session's thread limit. Dynamic workflows draw on a separate list with its own maximum of 20. The two lists are `subagents.predefined_agents` and `workflows.predefined_agents` in the agent's `multiagent` block.